After measuring her speed changes singly, the developer of a real-estate listing writer on the Claude API starts scripting every possible on/off mix. The run count quickly outgrows her budget.

A measured latency search avoids the full cross, which is unaffordable on any real eval. It tests a short list of combinations, meaning sets of changes switched on together:

1. Every change off.
2. Every kept change that isn't a trade on. A trade is a kept change that costs quality or money.
3. That second set plus, in turn, each trade and each "can't tell" change (a result within the noise) still in play.

Changes sized from the logs aren't crossed. If she has two trades and one "can't tell" in play, she gets five combinations, and she runs each on the model, effort and thinking configurations carried forward.